A backend developer exports per-member integration usage for a company of several thousand people and gets exactly 100 rows back. He assumes most staff were idle that day.

He has only the first page. On the Claude API's Get Connector Usage endpoint, `limit` sets the number of results per page, from 1 to 1000, and defaults to 100. He can raise it:

```
GET /v1/organizations/analytics/connectors?date=2026-03-10&group_by[]=user_id&limit=1000
```

To read past any page, he takes the `next_page` field from the response and sends it as `page` on the following request:

```
GET /v1/organizations/analytics/connectors?date=2026-03-10&group_by[]=user_id&limit=1000&page={next_page}
```

The cursor is opaque, so his code should pass it along as received rather than build or parse it. The endpoint is available to organizations on a Claude Enterprise plan and requires an API key with the `read:analytics` scope.